**I built an alert that fires when the latest minute is absent from Claude's usage analytics results, assuming traffic had stopped. It goes off while our app is clearly working. What am I missing?**

An absent bucket has two possible causes in the Usage and Cost Analytics API (beta). First, the API never emits a zero-filled row: when you split results with `time_bucket_width`, any bucket without usage or cost is simply left out. Second, a recent bucket can be empty because its data hasn't arrived yet, even though requests were made during that period.

Your alert can't tell those two cases apart from the missing row alone. Don't read a gap at the newest end of the series as zero traffic; query that period again later before drawing a conclusion.